Claude Managed Agents, Anthropic's hosted agents, is the agent behind the chat in the Chat SDK × Claude Managed Agents quickstart (`managed-agents/chat-sdk` in anthropics/claude-quickstarts). Its work is all server-side. That covers the tool loop, the sandboxed web research that the analyst performs, session state, and memory stores, which are optional. Vercel's Chat SDK handles the chat surface that the user types into.